**Cowork won't read any links on my work account**

*At home I paste a URL and Claude reads it. At work it fetches nothing. A friend at another company says she gets asked before every single page. Are we doing something wrong?*

Organization settings can explain both experiences. In some organizations, web fetch (Claude retrieving a web page to read it) isn't available in Cowork, and Claude fetches no links. An admin can also require a prompt before each fetch, which matches what your friend sees. Under that requirement, the **Allow all for this website** button might cover only the current link.

This describes Cowork tasks that run on your computer in the latest version of Claude Desktop. Earlier versions and tasks that run in the cloud can differ.